"I wiped everything, so why did Claude start replying here?" asks a coffee roaster's developer. Claude had been switched off in `#wholesale-orders`, and his script cleared that along with the channel's other settings. An attached Bundle is also still there.

Both effects follow from how a reset works in the Claude Tag API, a beta limited to Claude Enterprise organizations. After its settings are cleared, a channel inherits whether Claude is on. A plain read returns only stored values, so an inherited setting is `null` in the JSON:

```python
client = anthropic.Anthropic()

channel = client.beta.organization.claude_tag.slack_channels.retrieve(
    "slch_011CZkZmRt4vNq8sHbYw2KdX"
)

print(channel.settings.enabled)
```

This Python call omits `include_inherited`, so its output doesn't show whether Claude is on in the channel. Clearing settings also leaves the channel's own Claude Tag Bundle attachments in place. To remove them, he must detach each Bundle.